Leila builds a recipe-planning server for the Model Context Protocol (MCP). She wishes the protocol had a built-in concept for "browse a catalog, then act on an item," and she begins sketching a new protocol feature for it.

Before going further, she should apply the MCP design principle "composability over specificity." MCP provides three foundational primitives: resources, tools and prompts. Protocol features are not added for use cases that can be constructed from these building blocks, which keeps the surface area small and implementations simple. Leila's first step is to try assembling her flow from resources, tools and prompts. If that works, a dedicated feature would cut against the principle. When patterns emerge from this kind of composition, extensions capture them; MCP Apps and Tasks are two examples of such extensions.